Which fix comes first? A used-book marketplace's cataloging agent handles single titles well but fails on whole estate collections. Its server receives model output incrementally, and the developer's instinct is to abandon incremental delivery altogether. He also administers the relay that carries the model calls.

Because he controls the relay, he should start there. On a self-hosted Claude Managed Agents server that streams, failing long replies are fixed first by turning off buffering in the model gateway. Buffering that holds a reply past `limits.stream_idle_timeout` (5 minutes by default) makes the server retry until the turn fails, and each attempt might be billed.

Disabling streaming is the fallback for when buffering can't be turned off. It requires read timeouts matching `limits.model_call_timeout` (20 minutes by default) on the gateway and its proxies, the `gateway` provider, and then `inference.gateway.streaming` set to `false`.